**Decision guide: does Senior Digital Skills Class fit the task?**

An organizer looking through the Claude marketplace can check Senior Digital Skills Class, a plugin from Lex of SigmaStudioz, against a few questions. The answers below rest on what the plugin's listing states.

**Who are the learners?** The plugin is aimed at a class for older adults, and the class is described as hands-on and about digital skills.

**Which stages of the work need help?** Four are named: planning the class, funding it, running it and measuring it.

**Is money part of the problem?** According to the listing, the plugin comes with "honest funding leads" and "a cost sheet."

**Do results need to be measured?** The listing includes "pre/post outcomes," meaning outcomes from before and after.

**Is learner safety addressed?** "Learner-safety boundaries" are among the items that the listing says come with the plugin.

**What does the plugin contain?** It includes one skill, the component shown under the heading "What's included." That skill is named `senior-digital-skills`, and it has the same purpose as the plugin: to plan, fund, run and measure the class.

**Do the planned lessons match?** The skill's summary gives topics such as phone basics, QR-code menus, parking and transit apps, wallet passes and tickets, store and restaurant apps, and video calls. For example, an organizer who wants to teach older adults to open a QR-code menu and to make a video call would find both subjects named there.